Keel, a Claude marketplace plugin for Hyperliquid crypto perpetual futures strategies, lists five things a user can do with it in Claude. Users can build and edit strategies by describing them, and they can backtest them and compare runs side by side. They can start from a verified strategy in the Keel library, keep notes on strategies and share a result by link, and see how the strategies they run in Keel are doing.